**The gateway team is replacing our permanent key with tokens that expire. The request format is still the Claude API's. Does my self-hosted Claude Managed Agents setup have to change?**

Yes. The default provider (`anthropic`) fits a gateway that accepts the same requests as the Claude API and takes one long-lived credential. Short-lived tokens are one of three things that move you to the `gateway` provider. The other two are a credential carried in another header and model IDs that belong to the gateway. In any of those cases, the provider and format become:

```yaml
inference:
  provider: gateway
  gateway:
    format: anthropic-messages
```

The `gateway` block also takes a `url` and a `model_map`, and short-lived tokens use a `credentials` block with `supplier: oauth_exchange`.